A forum gist is currently the only thing checking Anthropic's access records at a company that makes a board-game rules assistant on Claude. The developer who inherited it wants a tool from Anthropic, with code she can read before running it.

That tool is `axt-verify`, Anthropic's open-source verifier, published at https://github.com/anthropics/axt-verify. It checks the Access Transparency transparency log, an append-only, signed record of `anthropic_access` and `cmek_preserve` events served through the Compliance API. The log is in beta, so endpoints and response shapes can change, and Access Transparency is available to eligible customers.

She sets `ANTHROPIC_COMPLIANCE_ACCESS_KEY` to a key with the Activity Feed scope and passes the organization UUID with `--org`. Exit status `3` with `404` responses is expected until the organization's first Access Transparency event creates the log.